**Security proxy for Claude Code cloud sessions**

The security proxy is an HTTP/HTTPS network proxy that Claude Code cloud sessions run behind in Anthropic-hosted environments. Outbound internet traffic from the session's virtual machine (VM) passes through it. The proxy provides protection against malicious requests, along with rate limiting and abuse prevention. A self-hosted environment is the exception, since its outbound traffic leaves through your own network boundary instead.